**Anti-formatting rules inherited from older prompts**

Anti-formatting rules are prompt instructions that discourage bullets, bold and similar markup. Many prompts carry them because earlier models overused bullets and bold in chat. Claude Fable 5.1 leans the other way: it uses bold less and is less likely to add headers, lists or quotation marks. For this model, delete such language or replace it with a rule that states when specific formatting is appropriate.